The `input_tokens` field of a Claude API response's `usage` object counts tokens processed at full price, which with prompt caching means only the uncached remainder. Taken alone, it makes a cached prompt look smaller than it is. Tokens written to cache and tokens read from cache sit in two other fields, and all three must be added. In Python:

```python
total = (
    response.usage.input_tokens
    + response.usage.cache_creation_input_tokens
    + response.usage.cache_read_input_tokens
)
```